**Before and after: five prompt rewrites for Claude Opus 5**

Each pair shows a prompting habit, a revision and the Claude Opus 5 behavior behind the change.

**1. Code review**
Before: "Only report high-severity issues."
After: a request to report every finding, with filtering done in a separate pass.
Claude Opus 5 might obey the restriction literally and surface less. Its reviews catch real bugs at a high rate per pass, and the extra findings are mostly real issues.

**2. Progress messages in an agent**
Before: a list of things the agent must not say.
After: a description of the desired updates, with sample messages.
In agentic sessions, Claude Opus 5 readily announces what it will do next and often writes more per message than prior models. Positive examples tend to work better than prohibitions, and the same method can raise narration as well as lower it.

**3. A coding task**
Before: requirements sent piece by piece over several turns.
After: one complete specification at the start.
Claude Opus 5 performs best when it has the whole task and room to run, and it finishes the work without leaving stubs.

**4. Slides and spreadsheets**
Before: "Make a deck."
After: the same request with the required template or style included.
Claude Opus 5 builds well-structured decks and multisheet spreadsheets with non-trivial formulas, but a specific style has to be stated.

**5. A long system prompt**
Before: one conciseness instruction with no reminder.
After: the instruction plus this reminder near the end:

```text
<tone_preference>
Keep outputs reasonably concise.
</tone_preference>
```